Seven of the nine settings available when defining an agent in Claude Managed Agents can be skipped. A system prompt, tools, MCP server connections, skill references, a description, multiagent configuration and free-form key-value pairs are all optional; they map to `system`, `tools`, `mcp_servers`, `skills`, `description`, `multiagent` and `metadata`. What cannot be skipped is a human-readable label and a choice of Claude model, supplied as `name` and `model`:

```json
{"name": "Data cleaner", "model": "claude-opus-5-6"}
```

Together these fields make up the agent object created at `/v1/agents`.